Example remote MCP servers in the Claude Platform documentation belong to third parties. Anthropic does not own them, does not operate them and does not endorse them. They are services designed to work with the Claude API, reachable through the Anthropic MCP connector API, and they give remote access to tools over the MCP protocol. Users should connect only to those they trust, after reviewing the security practices and terms of each.